**Inviting someone to an organization by email through the Claude API**

An administrator who wants to bring a new person into an organization programmatically sends that person an invitation addressed to their email. In the Claude API, this takes a POST request to the path `/v1/organizations/invites`, the operation named Create Invite. The request may carry an `anthropic-version` header, such as `anthropic-version: 2026-10-21`, but that header is optional for this endpoint. The invitee's address goes in the `email` field of the JSON body, alongside the `role` that the person should receive.